Choosing between two ways to build a family history researcher, a genealogist turned developer looks at her list of archive sites. It has 75 entries, a few use non-Latin characters, and some point to a single collection inside a larger site.

Both the Messages API and Claude Managed Agents restrict `web_search` and `web_fetch` with `allowed_domains` or `blocked_domains`. Managed Agents, where the feature is in Beta, adds limits that the Messages API does not have:

- Each list holds a maximum of 64 domains.
- Domains must be ASCII. The Messages API accepts Unicode entries, though it recommends against them.
- Domains listed for `web_fetch` cannot include a path.

Her list touches all three. To use Managed Agents, she would cut it to 64 ASCII domains or fewer, remove paths from the `web_fetch` entries, and send the `managed-agents-2026-04-01` beta header.